**`ToolError` in the browser toolset**

`ToolError` is the exception for reporting a failure to Claude in the beta browser toolset of Anthropic's Python and TypeScript SDKs. When a driver member (an action method) or the SDK raises it, Claude gets its message as an error result, and the run goes on. Other exceptions, apart from `ToolsetUsageError`, don't end the run either. They arrive as error results formatted `ClassName: message` in Python and `Error: message` in TypeScript.